**"Skill usage reports are not available on this connection."**

The reply `Skill usage reports are not available on this connection.` appears when you're connected to a Claude Code session through Remote Control, from your phone or browser, and ask for the skill usage report. The command behind that report is `/skill-doctor`, and the fix is to type it in the terminal of the machine hosting the session. Two other conditions also rule the command out: a Claude Code version earlier than v2.1.252, and a session that skips feature-flag fetching.